The system prompt of a theatre's seat-availability agent no longer contains the box-office API key. Its developer moved the key into the first user message of each Claude Managed Agents session, reasoning that a message is more short-lived than a prompt.

The move gains nothing. A key written into either the system prompt or a user message persists in the session's event history, so neither place is a safe workaround for passing a secret.

Two supported routes keep the key out of the conversation. A vault credential, referenced at session creation through `vault_ids`, lets Anthropic add the secret after a request leaves the sandbox; for an API key that is the `environment_variable` type. Where a vault doesn't fit, as on self-hosted sandboxes that don't yet support that type, a custom tool works: the theatre's orchestrator answers an allowed `agent.custom_tool_use` event with `user.custom_tool_result`.